A report on chat and session tags in which not one row carries a value calls for a review of the request, the reading code, and the tag's settings. In Claude Platform's Usage and Cost Analytics API (beta header `analytics-usage-cost-2026-08-24`), the tag might not be allowed on chats and sessions. The code might look somewhere other than `claude_apps`, or use a spelling that differs from the stored tag key. The request might also lack the grouping for this kind of tag, which is `tags.claude_apps[<key>]`.